**Q: Suppose we add a new product line next year and our posting rules grow. With Claude doing moderation, how much relabeling work lands on my team?**

Extensive relabeling of training data isn't required. As product or customer needs evolve, Claude can easily adapt to changes or additions to your moderation policies. The contrast is with traditional machine learning: once such an approach has been established, changing it is a laborious and data-intensive undertaking. If you expect your moderation policies to change or evolve over time, as a new product line suggests, that's one of the key indicators for choosing Claude over a traditional ML or rules-based system.